**Someone mentioned "AWS's Web Search Tool" for Claude agents on Bedrock. Where does it come from, and can every session use it automatically?**

In Claude Managed Agents on Amazon Bedrock (beta), AWS's Web Search Tool is an MCP tool. It reaches the agent through Amazon Bedrock AgentCore Gateway, the service that gives agents their MCP tools. It is separate from the agent toolset's built-in web search, which is not available on Amazon Bedrock.

Access depends on two controls: the IAM role that the session runs as, and the gateway's own authorization. Together they govern access to the gateway's tools, so check both when you plan which sessions can search. AWS describes the tool on its [Add tools and skills](https://docs.aws.amazon.com/bedrock/latest/userguide/claude-managed-agents-bedrock-tools.html) page.